**The eval suite as a live suite**

An agent eval suite, the set of tasks and checks that tests whether a coding agent still meets its standard, should be seen as a live suite according to Anthropic's AI-native SDLC playbook. As models improve, cases that once discriminated stop doing so, and new cases arising from ongoing monitoring must be added. Production incidents are one defined input. Each incident gets an eval, the team that owned the incident writes it, and the eval remains in the suite as a regression test.